**An internal assistant wired to many systems**

Consider an internal assistant on the Claude API connected to calendars, ticketing, billing and a dozen other systems, each exposing several tools. A question about tomorrow's meetings touches perhaps two of them, so loading all the definitions into the context window would mostly fill it with unused schemas. Claude can instead find the handful it needs from the library dynamically. The server-side tool that provides this is tool search, meant for cases with many tools and few relevant per request.